Halfway through assembling snippets from the Kotlin weather tutorial, Grace, an instructor preparing a workshop on connecting tools to Claude, wanted a finished project to compare against her own. Piecing fragments together had left her unsure whether she had missed something.

The complete code for the Kotlin Model Context Protocol (MCP) weather server is in the `modelcontextprotocol/kotlin-sdk` GitHub repository, in the `samples/weather-stdio-server` directory:

https://github.com/modelcontextprotocol/kotlin-sdk/tree/main/samples/weather-stdio-server

Grace opens that directory beside her project and checks her files against it. Before the workshop she notes two conditions for attendees. Building the Kotlin weather server requires JDK 17 or higher. The tutorial's server uses MCP protocol version 2025-11-25, as supported by the latest stable release of the MCP Kotlin SDK, so clients that also support that version can connect, while clients supporting only 2026-07-28 cannot.